**Pitch in the Claude marketplace**

Pitch is a presentation plugin with a listing in the Claude marketplace at claude.com/marketplace/plugins/pitch. Its one-line description reads: "Create, edit, and share presentations, then see who engaged with them". That line covers both the work of making a deck (a set of presentation slides) and what happens once other people have it.

On the making side, the listing says that users can build on-brand decks directly from Claude. The material comes from context that the user has already connected, which Pitch pulls from as the deck is built.

Two methods of construction are described. In the first, the user describes what is wanted, and Pitch creates it in the style of the user's template. In the second, Pitch takes the user's data and fills in variables with it, and the listing presents this method as the one for precise results.

The plugin's stated scope extends past new decks. According to the listing, users can also do four other things:

- search their decks and reuse the content in them
- organize their workspace
- set up share links
- track engagement

The last two items correspond to the second half of the one-line description, where a finished presentation is shared and its owner sees who engaged with it.